**Why new US Bedrock sessions opened on Opus 5.6**

From 2026-12-21, a new Amazon Bedrock session in the US could open on Opus 5.6 without an administrator having picked it. Claude Desktop v19.39161.7 introduced this starting model for third-party deployments under two conditions: people sign in with AWS, and no model list has been configured. The remedy for an administrator who wants a different selection is to fill in that list, which is the `inferenceModels` setting.